**I want to see every credential on one of our Claude Tag Bundles. The list comes back newest first, right?**

Yes. The List Bundle Credentials endpoint in the beta organization API returns the credentials that a Claude Tag Bundle holds, ordered newest first by their `created_at` field. You call it with a GET request and the Bundle's ID in the path:

```
GET /v1/organizations/claude_tag/bundles/{bundle_id}/credentials
```

The response contains no secrets. You can use the list to see which credentials the Bundle has and in what order they were created, but you cannot read the secret behind any of them from it.